# Pre-flight checklist: enabling dynamic workflows on an agent already in service

Use this list before an existing Claude Managed Agents (beta) agent gains dynamic workflows, the feature in which the agent writes a program that runs many agents in the background. The required `multiagent_20261001` type is unavailable on Amazon Bedrock.

- [ ] **Choose the target block.** `multiagent.type` must be `"multiagent_20261001"` with `workflows` enabled. That type turns on `subagents` (delegation) by default as well. An agent that should run workflows and never delegate needs this block:

```json
{
  "multiagent": {
    "type": "multiagent_20261001",
    "workflows": { "type": "enabled" },
    "subagents": { "type": "disabled" }
  }
}
```

- [ ] **Search the custom tools for `ant__`.** The prefix is reserved. With a custom tool such as `ant__lookup` on the agent, an update returns a 400 error until `tools` is sent without that name. Put the rename or removal in the same update that turns dynamic workflows on.
- [ ] **Check the listed agents too.** A new session is refused with a 400 error when its agent, or any agent in the `predefined_agents` list of `workflows` or of `subagents`, carries such a tool.
- [ ] **Plan for new sessions.** A session takes a copy of the setting at creation. Sessions opened before the update keep their earlier copy, so only sessions created afterward reflect the change.
- [ ] **Decide the budget before creating those sessions.** A session budget caps what the session spends, workflow runs included, and it can't be added to a session that already exists. The amount is in cents, so `"500"` means $5. Reaching the budget pauses the runs. Raising or removing it resumes the runs that the budget paused, except any that an interrupt also paused.